**Trying to tidy my imports. Can a Python driver for Claude's browser use tool pull everything from one module?**

Anthropic's example for the Python SDK's browser toolset class (beta) uses three modules besides the client import. `ToolError`, which a URL policy raises to refuse an address, comes from `anthropic.tools`. The base class and its result, state and context types come from `anthropic.tools.browser`. The input types that members such as `left_click` receive come from `anthropic.types.beta`.

```python
from anthropic.tools import ToolError
from anthropic.tools.browser import (
    BetaAbstractBrowserToolset20260801,
    BetaBrowserNavigateResult,
    BetaBrowserState,
    BetaScreenshotResult,
    BetaToolsetCallContext,
    BetaURLContext,
)
from anthropic.types.beta import (
    BetaBrowserLeftClickInput,
    BetaBrowserNavigateInput,
    BetaBrowserScreenshotInput,
)
```

If your state report builds tab entries with `BetaBrowserStateTabEntryParam`, add it to the `anthropic.types.beta` group, even though `BetaBrowserState` itself sits in `anthropic.tools.browser`.